**Finance wants a formula for our Claude agent's spend. Can I just multiply message length by the token rate, or do tools complicate it?**

Message length alone will undercount. A Claude API request that uses tools (also called function calling) is priced on three things:

1. All input tokens sent to the model, including the tokens in the `tools` parameter where your tools are described.
2. The output tokens that the model generates.
3. Usage-based charges for server-side tools, which are the tools that run on Anthropic's infrastructure. Web search, for example, charges per search performed.

The third item applies to server-side tools only. An agent whose tools all run in your own application needs just the first two terms in the formula.